**Is there a way to work on my Canva designs from inside Claude instead of switching back and forth?**

Yes. The Claude plugin marketplace lists a Canva plugin that connects Claude to Canva's MCP server. Through that connection you can create, edit, review, resize and brand-check Canva designs by talking to Claude in natural conversation. There is one prerequisite to plan for: the plugin requires connecting to the Canva MCP server, so installing it is not the whole setup. The marketplace listing sums up its purpose in one line: "Create, edit, review, resize, and brand-check Canva designs with the Canva MCP server."